# Decision Guide: Scopes for a Zoom App That Works with Live Meetings

Match the app's task to a Zoom granular OAuth scope, the string listed against each Zoom API endpoint in the scopes reference of the partner-built Zoom plugin in Anthropic's knowledge-work-plugins repository. All scopes named here come in an unsuffixed form and an `:admin` form, and each answer says whether a `:master` form is listed.

**Does the app manage a livestream?** Pick `meeting:update:livestream` to update it, `meeting:update:livestream_status` to update its status and `meeting:read:livestream` to get its details. All three have `:master` variants.

**Does it need a token?** Three endpoints return one, each under its own scope. A meeting's token uses `meeting:read:token`, which has `:master`. The join token for live streaming uses `meeting:read:live_streaming_token` and the join token for local recording uses `meeting:read:local_recording_token`, and neither has `:master`.

**Does it use in-meeting controls?** The scope is `meeting:update:in_meeting_controls`, and `:master` is listed.

**Does it change live meeting messages?** Updating a message calls for `meeting:update:live_meeting_chat_message`, and deleting one calls for `meeting:delete:live_meeting_chat_message`. No `:master` form is listed for either.

**Does it add or delete a meeting app?** Choose `meeting:write:open_app` to add and `meeting:delete:open_app` to delete, both without `:master`.

**Does it update a participant's Real-Time Media Streams (RTMS) app status?** That endpoint lists `meeting:update:participant_rtms_app_status`, with no `:master` variant.

**Does it look up upcoming meetings or a SIP URI?** Listing upcoming meetings uses `meeting:read:list_upcoming_meetings`, and getting a meeting SIP URI with passcode uses `meeting:write:sip_dialing`. Both lack `:master`.